Choosing, call by call, which levels of service a Claude Messages API request may run on comes down to one request field. A developer can permit both Priority Tier (prioritized capacity from an existing commitment) and the fallback to other capacity, or can restrict the call to standard capacity. The field is `service_tier`. The permissive option is spelled `"auto"` and applies when the field is omitted; the restrictive one is `"standard_only"`. No third value is accepted. Anthropic labels service tiers as legacy.

```python
client = anthropic.Anthropic()

message = client.messages.create(
    model="claude-opus-4-8",
    max_tokens=1024,
    messages=[{"role": "user", "content": "Hello, Claude!"}],
    service_tier="standard_only",
)
```

The example uses the Anthropic Python SDK.